When a Linux bot built on the Zoom Video SDK never receives `onSessionJoin` or its other callbacks, one documented cause is the program's waiting loop. Sleeping inside `while (running) { sleep(); }` keeps the process alive but delivers no SDK events, because event dispatch inside the SDK depends on Qt/GLib. The required replacement is a GLib main loop:

```cpp
g_main_loop_run(g_loop);
```

This rule comes from the Session Join Pattern example in the partner-built Zoom plugin, kept in the anthropics/knowledge-work-plugins GitHub repository, which says a GLib main loop MUST be used.